**`sessions.list` in the Managed Agents TypeScript MCP server**

`sessions.list` is among the Claude Managed Agents endpoints that the TypeScript MCP server quickstart in anthropics/claude-quickstarts (`managed-agents/mcp-server-typescript`) deliberately leaves unexposed. A tool built on it would enumerate every session in the workspace. The quickstart advises adding it only with the allowlist filter that `listAgents` uses. The allowlist is the server's optional `ALLOWED_AGENT_IDS` setting, which narrows what a caller can reach to the agents named in it.